Planning protocols are among the example instructions that Claude Academy's AI Fluency for Students course suggests for an AI learning partner such as Claude. For general planning, the student asks the AI to gather information about their various commitments so they can plan coursework and other activities. For specific assignment planning, the student asks the AI to test their understanding of the assignment brief so they are sure what is expected of them.